**Moving a Zoom Team Chat integration to production**

Setting up an Nginx reverse proxy, configuring a base path and setting up the OAuth redirect URI are the production deployment topics that the Zoom plugin for Claude names for a Team Chat integration. The plugin is partner-built and lives in Anthropic's knowledge-work-plugins repository. Its build-zoom-team-chat-app skill sends readers to one file for all three: concepts/deployment.md, titled the Deployment Guide.